**The Anthropic account team's role in GitHub linking for ZDR organizations**

The Anthropic account team is the contact for an organization that has zero data retention (ZDR) enabled for Claude Code and needs to link GitHub. ZDR prevents the Claude GitHub App from being linked to the Claude organization, and the account team is who discusses the organization's ZDR configuration with it.